Lucia, a graphic designer, keeps her Claude sidebar tidy, with only two starred client projects. One morning a third starred item appears, named "Ask" plus her company's name, and she never added it. She seldom looks up company information and wants it out of the way.

The item is the enterprise search project, which Claude for Work (Team and Enterprise plans) provides for searching an organization's connected tools. It is starred in users' sidebars by default when the feature is enabled for the organization, which explains why it showed up without any action from her. To unstar or hide the project, Lucia clicks the "..." next to it in the sidebar and selects "Unstar". Removing the feature from users' accounts is a separate step, in which an Owner disables it organization-wide.